**How to give a Claude Managed Agent precedent search over MongoDB Atlas**

The Claude Cookbook's Python fraud review agent finds precedent, meaning similar cases that were already decided, through a custom tool named `hybrid_search_similar_frauds`. The tool needs a `transaction_id` and accepts an optional `k`, which defaults to 5. Its host-side handler works in these steps.

1. Load the transaction and reuse its stored `embedding` and `text` as the query.
2. Size the candidate pool. Reranking is off by default (`enable_rerank=False`) and the pool is then `k`. With reranking on, the pool is `k * fanout`, and `fanout` defaults to 5, so `k=5` requests 25 candidates.
3. Run a `$rankFusion` pipeline, which merges vector and full-text rankings on the server and requires MongoDB 8.0 or later. Restrict it to the statuses in `DECIDED_STATUSES`.
4. Remove the transaction under review from the candidates.
5. If reranking is enabled and a reranker was supplied, order by `relevance_score`, drop repeated `transaction_id` values and keep the best `k`. Otherwise take the first `k`.
6. Reduce each match to a fixed field list before returning it:

```python
keep = ("transaction_id", "text", "amount", "sender", "recipient", "decision", "score")
```

The sibling `get_transaction` handler trims too, leaving out only `embedding` and `_id`.

The precedent pool grows as reviews finish. When a decision is recorded, the transaction's `status` is set to `approved` for an `approve` decision or `rejected` for a `reject`. Those past-tense values match `DECIDED_STATUSES`, so later searches can return the case.